**Can I paste the removal commands for a Claude Enterprise MCP tunnel install exactly as written? What do they assume about my setup?**

Check two assumptions first. Unless a step says otherwise, Helm commands use `values.yaml` and the name `mcp-tunnel`, and Docker Compose commands run in the install's deployment directory. If the install was given another install name, put that name in place of `mcp-tunnel` in each of its steps and commands, including those of related procedures you follow along the way. For an install named `tunnel-b`, `kubectl -n mcp-tunnel scale deployment/mcp-tunnel --replicas=0` becomes:

```bash
kubectl -n tunnel-b scale deployment/tunnel-b --replicas=0
```

On Helm, also use the cluster context of the install that the step targets.